**Unified Claude and Chat availability on 3P**

Unified Claude determines whether users of Claude Desktop on third-party (3P) have Chat, the conversational surface for quick questions and drafting. It is on by default, and in that state chats and tasks form one combined experience. Setting `desktopHome` to `off` turns it off, and users then have no Claude tab. Under either state, Claude Desktop ignores three keys: `chatTabEnabled`, `chatAdvancedFileAnalysisEnabled` and `coworkTabEnabled`.